**Q: What are the four Ds?**

Delegation, Description, Discernment, and Diligence. They are the four competencies of Anthropic's AI Fluency Framework, also called the 4D Framework. The framework splits AI Fluency, the ability to interact with AI systems effectively, efficiently, ethically, and safely, into these four parts. The competencies are interconnected and interlocking, and they pair up into what the framework calls the Two Nested Loops. Description and Discernment operate inside the work, while Delegation and Diligence operate around it. Claude Academy's AI Fluency for Creative Work course introduces all four in its lesson "The 4D Framework."